**Receive mode, step 3, of the ip-legal cease-desist skill**

Step 3 of receive mode in the cease-desist skill (ip-legal plugin, Anthropic's claude-for-legal repository) assesses the exposure of the party that received a cease-and-desist letter. It poses four questions. Is the recipient actually infringing, on what the record shows? Could it stop easily, weighing the cost of compliance against the cost of a fight? Is the sender a troll or a real claimant, checking public dockets if time permits? What is at stake beyond the dispute, such as brand equity, customer relationships and precedent for similar inbound letters?